Imagine saving a correctly signed Claude Managed Agents webhook request and feeding it to your Python handler an hour later. Verification refuses it even though not one byte changed, because payloads older than roughly 5 minutes are rejected. The freshness check is built into the same beta SDK call that confirms authenticity:

```python
event = client.beta.webhooks.unwrap(raw_body, headers=headers)
```

Here `raw_body` and `headers` are the request's untouched body and headers. `client.beta.webhooks.unwrap()` returns the parsed event only when the payload is both properly signed and recent.